**Q: What are the four Ds in AI Fluency, and who came up with them?**

They come from the 4D Framework for AI Fluency, which identifies four core competencies: Delegation, Description, Discernment and Diligence. The framework was developed through a research collaboration between Professor Rick Dakan of Ringling College of Art and Design and Professor Joseph Feller of University College Cork. AI Fluency itself is the ability to collaborate effectively with AI tools such as Claude, and the four competencies in combination can help you make the most of your AI interactions.